**Pushes aren't reaching members**

Months ago, someone at Lena's nonprofit connected the repository of in-house plugins to Claude and left automatic updates off. Now a volunteer developer pushes improvements weekly, and Lena is considering removing the repository and adding it again just to change that option.

There is no need to start over, because organization plugin sync on claude.ai lets her enable automatic sync on an existing marketplace, the term for a synced repository of plugins. She goes to **Marketplaces** in **Organization settings**, opens the marketplace, and turns on **Sync automatically**.

One more check follows. If the page shows **No webhook yet**, she selects **Configure webhook** and then **Enable webhook**. With automatic sync in place, pushes to the repository's default branch start a sync.